**Q: How do I actually install the sandbox runtime and start Claude Code in it? And can it wrap an MCP server on its own?**

Install the package (a beta research preview) globally, using a prefix that lies outside every path you've made writable:

```bash
npm install -g @anthropic-ai/sandbox-runtime
```

Put your settings file in place, either `~/.srt-settings.json` or one passed with `--settings`. Then, from your project directory, run:

```bash
srt claude
```

Claude Code comes up inside the sandbox with the filesystem and network limits you configured. The answer to your second question is yes: `srt` also sandboxes standalone MCP servers and other helper processes.